The instructions that Kenji's team gives Claude Code have grown into one long file that mixes testing practice, stylesheet conventions and database migration advice. The migration advice matters for only a handful of files, yet it comes along in every session.

The `.claude/rules/` directory lets a project split its instructions into topic files, and frontmatter (the metadata block at the top of a file) decides when each one loads. Rules without `paths:` frontmatter load at session start. Rules with `paths:` frontmatter load on demand for matching files.

Kenji creates one rule file for testing and leaves out `paths:`, so it is present from the start. He gives the migration and stylesheet rules `paths:` frontmatter that matches their files. Like `CLAUDE.md`, rules are guidance that Claude Code doesn't enforce; enforced behavior needs hooks or permissions.